**What values go in the version and beta headers?**

*I'm new to beta endpoints. I see that retrieving a Managed Agents session resource in the Claude API involves an `anthropic-beta` header, but I have no idea what string to put there, or which version date to pair it with.*

The documented example requests for Get Session Resource use this pair:

```bash
-H 'anthropic-version: 2026-10-21' \
-H 'anthropic-beta: managed-agents-2026-04-01'
```

The two dates differ, so take care not to swap them: `2026-10-21` is the `anthropic-version` value, while `2026-04-01` is part of the beta name `managed-agents-2026-04-01`. The same two headers appear in the examples for the direct Claude API, Claude Platform on AWS, and Google Cloud (Anthropic managed).